**Bypass permissions mode after Claude Code 2.1.326**

Bypass permissions mode in Claude Code, Anthropic's agentic coding tool, does not let every tool call through. Version 2.1.326 changed some tool calls in this mode to ask for approval, or to be denied where no one can be asked. The PowerShell tool was changed to ask about some more commands even in this mode and to refuse some of them. Some PowerShell commands that define a function named like a built-in command are refused as well, so that Claude can rename the function.